Every script that a genealogy hobby app's assistant writes currently runs on a spare machine under the founder's desk, and each rebuild means an evening of installing interpreters and tools. The cloud sandboxes of Claude Managed Agents (beta) take over that chore. A cloud sandbox is an isolated Linux container on Anthropic-managed infrastructure. It arrives with programming languages, databases and utilities already installed, so the agent can use them immediately with no installation step.

The founder gets this by running the agent in a `cloud` environment, the only kind to which the pre-installed set applies. Keeping the desk machine as a self-hosted sandbox is a different arrangement: self-hosted sandboxes run on your own infrastructure and contain whatever your worker provides, so supplying the interpreters and tools would remain the founder's job.